**Decision guide: who coordinates the work in Claude Code?**

Three questions decide which parallel approach in Claude Code fits a job: who coordinates the work, whether the workers need to talk to each other, and whether the tasks touch the same files. The first question usually narrows the field fastest, and it has four answers.

*Claude, inside one conversation.* Use subagents. A subagent is a delegated worker within a single session that does a side task in its own context and hands back a summary. This is the right pick when a side task would fill the main conversation with search results, logs, or file contents you won't look at again.

*You.* Use agent view, a research preview that you open from the shell:

```bash
claude agents
```

It gives you one screen for dispatching and monitoring background sessions. Pick it when you have several independent tasks, want their status at a glance, and plan to step in only when one needs you. Those sessions report results only to you.

*Claude, supervising a group.* Use an agent team, which is a set of coordinated sessions managed by a lead, with a shared task list and messaging between agents. Claude splits the project into pieces, assigns them, and keeps the workers in sync. Agent teams are experimental and disabled by default.

*A script.* Use a dynamic workflow, where a script holds the plan in place of Claude's turn-by-turn judgment, runs many subagents, and cross-checks their results. It fits a job that outgrows a handful of subagents or needs more than one pass, such as a codebase-wide audit, cross-checked research, or a plan drafted from several angles.